The Model Context Protocol (MCP) is, in Anthropic's phrase, "USB-C for LLMs," where LLMs means large language models. USB-C gives phones, laptops and other devices one universal connector. Before it, each gadget had its own cable: Lightning for iPhone, micro-USB for Android and proprietary connectors for cameras. In Anthropic's comparison, MCP does the same job for AI by providing a universal format for LLMs to connect with external systems.